Risk and stress-test analytics run only on a saved portfolio, so a client review prep document can include them only if the advisor agrees to a save on the analytics platform. Lacking that agreement, the document is still written, with the analytics left out. The advisor hears the request a single time in a conversation, plainly worded, ahead of the first save and bundled into one message with any data question that remains open. These terms come from `/pre-meeting`, a skill in Anthropic's Claude for Financial Advisors plugin.